An architect of a nightly security job at a record label proposes two shortcuts: process only the Claude plugins whose timestamp moved, and rely on events to hear about removals.

Both shortcuts leave gaps in the Plugins API. A change to `content_scan` (the scan result) alone does not move `updated_at`, so a verdict that arrives late is missed. A plugin removed by a Git synchronization or an account deletion disappears with no event, and only the full list shows it is gone.

The job should page through `GET /v1/organizations/plugins?limit=100` until `next_page` is `null`. On every run it reads `content_scan` and `reach` (how far the served version reaches on members' machines and beyond) for every plugin.

Use an Enterprise Admin API key; `GET` endpoints accept `read:plugins`. The API is for Claude Enterprise organizations only, not Claude Console organizations or those with HIPAA readiness enabled.